Customers of a moving company photograph their rooms to get a quote, and an employee types a description of every photo so that Claude can estimate the load from text. That typing step is slow and misses things such as a piano behind a door.

Vision removes the middle step. With vision, Claude can read and analyze images that you send to it, so the app can send the room photos themselves along with the question about what needs moving.

Vision is a platform feature of the Claude Platform, meaning one that works across its APIs rather than belonging to a single API. The vision feature's own page says where it can be used. To check what a particular model supports from code, call the Models API, which returns a `capabilities` object for every available model.